Two questions reach Diego, a workforce coordinator, on the same morning: what is a newly trained employee recorded as able to handle, and who else on staff can handle Portuguese calls? The Zoom Contact Center API answers them from opposite ends, according to the endpoint inventory in the Zoom plugin of Anthropic's knowledge-work-plugins repository.

Starting from a person, GET on the user's skills path lists that user's skills and POST on the same path assigns skills. Removing one skill takes DELETE with both the user ID and the skill ID. Starting from a skill, GET on its `users` path lists everyone who has it.

```
GET    /contact_center/users/{userId}/skills            ListAUserSkills
POST   /contact_center/users/{userId}/skills            assignSkills
DELETE /contact_center/users/{userId}/skills/{skillId}  deleteASkill
GET    /contact_center/skills/{skillId}/users           listSkillUsers
```

The operation `deleteASkill` is summarised as "Unassign user's skill".